Anthropic's Usage and Cost Analytics API has two reports that serve as numerator and denominator for a Claude API model's effective realized rate, meaning the per-token price the organization was actually charged. `GET /v1/organizations/analytics/cost` provides amounts in cents, and `GET /v1/organizations/analytics/usage` provides the matching token counts.

```
realized rate (cents per token) = /cost amount / matching /usage token count
```

This calculation is the fallback for when the current Pricing page can't be fetched. It holds only if both reads span an identical range. Rows in the `priority` service tier are excluded, since their token cost reads zero.